**Does a developer's own API key reach the company gateway?**

A developer may have a personal Claude login or API key on the same machine where Claude Code in the terminal talks to the company's gateway. Neither credential is sent to the gateway under one condition: the terminal is using the organization's Enterprise Admin Console connection. If Claude Code drops that connection, the credentials configured on the computer come into play, and those can be the developer's own login or key.